`explorer-visuals` is the component of the Allium plugin for Claude that attaches charts to Allium Explorer queries. The marketplace listing for this blockchain data plugin says to use it when the user wants a visual on a query result, and names eight kinds: chart, graph, pie, table, map, sankey, treemap and value card.